**A colleague claims webhook-driven Claude ticket routing scales better and can stay entirely off the public internet. Is that right?**

Only the first half is. The webhook design, called push-based, has the support ticket system send a webhook event to your routing service, which then classifies the ticket's intent with Claude and routes it. It is more web-scalable than the pull-based alternative, where your code collects the latest tickets on a schedule. That advantage comes with a requirement, though: you need to expose a public endpoint. If you can't expose one, look at the pull-based approach, which is easier to implement but can make unnecessary calls when it runs too often or be overly slow when it runs too rarely.